**Who makes the Dx Devextreme plugin for Claude, and has anyone checked who they are?**

Dx Devextreme is made by DevExpress and is listed in the Claude marketplace under two categories, Engineering and Code. The plugin carries the Verified developer tier. That label has a specific meaning: verified plugins come from developers whose identity Anthropic has verified. So the answer to your second question is yes, Anthropic has verified the identity of the developer behind Dx Devextreme. The plugin itself is a set of skills for working with DevExtreme components in Angular, React, Vue, jQuery and ASP.NET Core Controls.